Reviewing yesterday's calls, a sales operations analyst spots one to a rep that went unanswered. She has the rep's call record in front of her and wants to know about the message the caller left, without searching through everything in the rep's mailbox.

The Zoom Phone API offers a route that starts from the call log. The operation `getVoicemailDetailsByCallIdOrCallLogId` gets a user's voicemail details from a call log:

```
GET /phone/users/{userId}/call_logs/{id}/voice_mail
```

The path takes two values, `{userId}` for the rep and `{id}` in the call log segment. Note that the last segment is the singular `voice_mail`, whereas the path that lists a user's voicemails ends in the plural `voice_mails`. The request is made against the base URL `https://api.zoom.us/v2`, as listed in the Zoom plugin's Phone reference in anthropics/knowledge-work-plugins.